Perhaps your agent goes quiet during long turns, launches more subagents than the job requires, or requests approvals it doesn't need and holds routine work. Maybe it stops with work unfinished, copies existing code, or points out problems without fixing them. Each of these is a known behavior to look for when prompting Claude Fable 5.2, and the symptom you observe tells you where to start adjusting. A separate case appears in the response itself, where this value marks a safeguard refusal:

```text
stop_reason: "refusal"
```